**Q: If I make my Claude Agent SDK agent return JSON in a fixed shape, does it lose the ability to search files and run commands first? I assumed a schema meant one prompt in, one JSON blob out.**

It keeps that ability. Structured outputs in the Claude Agent SDK are compatible with multi-step tool use. You pass a JSON Schema through `outputFormat` (TypeScript) or `output_format` (Python), and the agent chooses for itself which tools the task needs, works through as many steps as it takes, and merges what it gathered into one response that fits your schema.

That response arrives in the `structured_output` field of the result message. The SDK validates it against the schema and re-prompts on a mismatch. If validation doesn't succeed within the retry limit, you get an error result instead of data.